"Do you still remember your analysis of this hand?" A bridge-bidding trainer appends that question to debug sessions, trying to learn whether Claude Opus 5.6 had its earlier reasoning available. The developer wants something that code can check.

The Claude API reports it directly. On models with preserved thinking, Claude Opus 5.6 included, an app sends back thinking blocks, which hold Claude's reasoning from previous turns, and the API doesn't always keep them. The response carries `input_transformations`, a list of the thinking blocks that the API dropped or let through.

Logging that field matters because some drops raise no error. A block that a newly chosen model can't read is dropped without failing the request, and so is a Claude Opus 5.6 block sent from an account that didn't produce it and isn't linked to the one that did.